**Q: Which fields and ID formats should I expect under `slack_grid_channel.slack` on the Anthropic Terraform provider's Claude Tag channel resource?**

Expect two read-only strings. In `anthropic_beta_claude_tag_slack_channel`, the resource for a Slack channel set up for Claude Tag, the `slack_grid_channel.slack` block under `sources.instructions` or `sources.model` contains:

- `channel_id`, Slack's identifier for the channel. It starts with `C` or `G`, and the provider's documentation gives `C0456EFGH` as an example.
- `workspace_id`, Slack's identifier for the workspace the channel is in. It starts with `T`, and the documented example is `T0123ABCD`.

Written out in full, the paths for the model setting are `sources.model.slack_grid_channel.slack.channel_id` and `sources.model.slack_grid_channel.slack.workspace_id`.